Three responsibilities fall on a developer who lets Claude work with a shell or with files: running each requested action, keeping the shell session or filesystem alive between turns, and hosting any sandbox, such as a container or virtual machine. The stateless Claude API keeps none of that, and Anthropic provides no sandbox for client-side tools. Claude asks for an action with a `tool_use` block, and the developer's code answers with a `tool_result` after executing it locally. This arrangement is called client-executed, and it applies to both the bash tool and the text editor tool.